**Someone told me every MCP extension has to spend time as an experimental one before it can go official. True? And how does one graduate?**

Not true. SEP-2133, the Final-status Model Context Protocol proposal created 2025-01-21, encourages an incubation period as an experimental extension but doesn't require it.

An extension that did incubate becomes official through the standard SEP process, using the Extensions Track type, which marks a proposal as an extension rather than a core protocol addition. That SEP MAY point to the experimental repository and to reference implementations built during incubation as evidence that the extension is practical. SEP-2133 reflects the design as accepted, so consult the current MCP specification for changes made after it was finalized.